**Is adding a `context_management` edit all my TypeScript tool runner needs for auto-compaction, or is a beta involved too?**

Pass both. Automatic server-side compaction, where the Claude API summarizes the conversation itself, takes the `compact-2026-01-12` beta plus a `compact_20260112` edit with an `input_tokens` trigger:

```typescript
const runner = client.beta.messages.toolRunner({
  // ...
  betas: ["compact-2026-01-12"],
  context_management: {
    edits: [{ type: "compact_20260112", trigger: { type: "input_tokens", value: 100_000 } }]
  }
});
```

Note the two spellings: hyphens in the beta name, an underscore in the edit type. The trigger's `value` is the token threshold and must be at least 50,000. In the TypeScript SDK for API version `2026-10-21`, it takes over from `contextTokenThreshold` in the removed `compactionControl` option.